**Exercise: identify the platform from its fast mode coverage**

Fast mode gives supported Claude models up to 2.5x higher output tokens per second at premium pricing. Five platforms offer it, each with different models. Match each description to a platform, then check the answers.

1. A single model, Claude Opus 5.5, has fast mode here, through the Messages API. Requests carry no `speed` field.
2. The Messages API runs Claude Fable 5.2, Claude Mythos 5.2 and Claude Opus 5.6 in fast mode. Claude Opus 5.5 is missing, and Managed Agents has no fast mode support.
3. The same three models appear, plus Claude Opus 5.5, and Managed Agents is supported.
4. Only Claude Fable 5.2 and Claude Mythos 5.2 are covered, under IDs such as `claude-fable-5-2-fast`.
5. Claude Opus 5 can run in fast mode here and on no other platform.

**Answers**

1. *Microsoft Foundry (hosted on Azure).* The status is available. The request goes to a deployment of the fast mode model, whose ID ends in `-fast`.
2. *Claude Models on Google Cloud (Google managed).*
3. *Claude Models on Google Cloud (Anthropic managed).* Claude Opus 5.5 and Managed Agents support are the two things that separate it from the Google managed platform.
4. *Microsoft Foundry (hosted on Anthropic).* Both models are available through the Messages API under separate `-fast` model IDs. As on the Azure hosting option, the caller targets a deployment of the fast mode model and leaves out `speed`.
5. *The Claude API.* Fast mode on Claude Opus 5 is a research preview in both the Messages API and Managed Agents, and a developer has to contact their account manager to get access.